Quality can drop when Claude Sonnet 5.6 is prompted to think less, most of all on tasks that require reasoning. Prompting for less thinking ranks second among the ways to get faster responses, and it is for cases where the first option still leaves responses too slow. The first option is a setting in the Messages API request. In the Python SDK it is `low` effort:

```python
output_config={"effort": "low"}
```